**Q: Two bug agents in `/code-review`. Why two? What differs?**

They get different instructions. The code-review plugin in anthropics/claude-plugins-official has `/code-review` run agents 3 and 4, both Opus bug agents, in parallel. Agent 3 scans for obvious bugs and focuses only on the diff itself, without reading extra context. It flags only significant bugs, ignores nitpicks and likely false positives, and must not flag anything it cannot validate without looking outside the git diff. Agent 4 looks for problems that exist in the introduced code, such as security issues or incorrect logic. Its limit is one of location: it looks only for issues that fall within the changed code.